Connecting Claude to tools that enterprise teams already work in, including Atlassian, GitLab and AWS, is part of how one firm takes clients from AI experiments to governed production use. The firm claims half the Fortune 500 as customers, dates from 2005, and is a Claude customer as well as a Select partner in the Claude Partner Network. It is The Adaptavist Group, listed on the Claude Marketplace as Adaptavist.